# Decision Guide: What to Skip, Flag and Always Record in a SaaS Review

The saas-msa-review skill (commercial-legal plugin, Anthropic's claude-for-legal repository) reviews SaaS agreements across six categories: auto-renewal mechanics, price escalation, data portability and exit, uptime and SLA, subprocessors, and service changes and deprecation. Some items are conditional, and others apply every time.

**Which numbers count as acceptable?** The team's numbers. Claude is told to list what the contract says and compare it with `~/.claude/plugins/config/claude-for-legal/commercial-legal/CLAUDE.md`, never with thresholds hardcoded in the skill.

**Does the business depend on the service being up?**
- If not, skip uptime and the SLA (service level agreement). The skill's example is a survey tool, which does not justify spending negotiating capital.
- If so, check the uptime commitment, the measurement period (monthly, quarterly, annual), the remedy (how service credits are calculated, whether they are capped, whether they are the sole remedy), scheduled maintenance exclusions, and how credit-as-sole-remedy interacts with the liability cap.

**Can the company get its data out on leaving?** The skill frames departure as "when (not if)." Check export format (open/standard, proprietary-but-documented, "commercially reasonable"), export availability (self-serve anytime, on request during term, only at termination), the days of post-termination access, export cost (free, T&M meaning time and materials, per-GB or per-record), and deletion certification.

**Does the vendor keep "anonymized" or "aggregated" derivatives?** This is a material position. Confirm the team's stance and flag it either way.

**Did the renewal terms pass cleanly?** The outcome makes no difference to record-keeping. The exact renewal date and notice window are extracted and recorded regardless, because the renewal-tracker skill relies on them.